**What is `usage.iterations` for, and do I ever need it when tracking Claude API spend?**

You need it in two situations: when compaction is enabled, and when the advisor tool is enabled. The advisor tool is a beta feature that lets the executor model running the loop consult an advisor model on hard decisions.

With either feature on, some tokens are reported only in `usage.iterations` and never reach the top-level totals in `usage`, so a calculation based on those totals misses them. Sum over `usage.iterations` in place of the top-level numbers. While you loop, watch for `advisor_message` entries and price them at the advisor model's rates. If Claude Opus 5.5 is the executor and Claude Fable 5.1 is the advisor, those entries take Fable 5.1's prices.